Amara, a school district's device administrator, wrote a local MCP server entry whose program paths appeared only in the per-operating-system blocks. Freshly updated computers got the server, but machines on earlier app versions lost it.

Version differences in Claude Desktop on 3P explain this. Older versions ignore `platformOverrides`, the per-system settings in a `managedMcpServers` entry, and use the entry's own values. Those versions, and some later ones, also drop a local (`stdio`) entry that has no `command` of its own. Until all devices are updated, the Windows values belong in the entry itself, with the other systems handled as overrides:

```json
{
  "name": "gradebook",
  "transport": "stdio",
  "command": "C:\\Tools\\gradebook-mcp.exe",
  "platformOverrides": {
    "darwin": { "command": "/opt/tools/gradebook-mcp" }
  }
}
```

The entry now has its own `command`, so those versions keep it.